**The Triage requests recipe in Claude Tag**

Triage requests is a Claude Tag recipe that adds a weekly rollup to a Slack intake channel. The rollup also sweeps posts that never tagged Claude. It complements a standing role, which is an instruction saved to channel memory with `@Claude remember for this channel:`. A marketing standing role worded "when someone tags you on a request" answers the requests in which a person tagged Claude, and the weekly rollup from Triage requests picks up the ones that were posted without a tag.